**Removing ANTHROPIC_API_KEY from the current terminal**

`ANTHROPIC_API_KEY`, the environment variable whose key Claude Code prioritizes over a subscription, can be cleared from a terminal with one command.

macOS/Linux:
```
unset ANTHROPIC_API_KEY
```

Windows CMD:
```
set ANTHROPIC_API_KEY=
```

Windows PowerShell:
```
Remove-Item Env:ANTHROPIC_API_KEY
```

The `unset` command is a temporary removal. A key that was set permanently, in a shell configuration file or in the Windows environment variable settings, has its own separate removal procedure.